# Prompt review: an over-planned task in unified Claude

This review concerns the unified Claude experience, where chat and Claude Cowork share one conversation. It is available on Pro, Max, and Ultra plans, and on Team and Enterprise plans that have **Chat and Cowork unified** turned on.

**The draft.** A user with five interview notes planned to send a chain of messages:

> Read note one and summarize it.
> Now read note two and summarize it.
> (and so on through note five)
> Compare the summaries.
> Find a quote for each theme.

They also intended to hold a separate research task until this one was done.

**Comment 1: the breakdown isn't needed.** Given a multi-step task, Claude works through the steps by itself. Those steps can include reading the user's files, searching the web, running code, and putting the results together. Splitting the job into separate messages is work that the user can skip.

**Comment 2: ask for the result.** With the notes attached, one message is enough:

> Go through these five interview notes and pull out the top themes, with a quote for each.

Claude reads all five and answers with a list of themes, every one of them backed by a quote from the notes.

**Comment 3: the second task doesn't have to queue.** The unified experience lets a user have several tasks running at the same time, so the research task can start while the interview analysis is still in progress.